**Q: Our history is strictly append-only, so the prefix check is handled. Now finance wants simple questions sent to a less expensive model, and ops wants a backup model for outages. Anything new to think about?**

Yes, one more check applies. Once a single Claude API conversation goes to more than one model, its replayed `thinking` blocks face the model check in addition to the prefix check, and the two checks share the response. The model check asks whether the current model reads blocks from the model that produced them. The prefix check asks whether the conversation before the block is unchanged.

Cost routing and fallback both bring the model check into play. As of 2026-09-03 a switch doesn't fail the request, but blocks that the cheaper or backup model cannot read are dropped.